A session in the Claude Agent SDK for Python can either hold on to the system prompt from its first request or rebuild the prompt for each request. Holding on to it improves prompt caching when sessions are resumed, and rebuilding suits a developer who is still adjusting `append` text. The choice is made with the `snapshot` field, True for the recorded prompt and False for rebuilding. SDK release 0.2.153 added that field to `SystemPromptPreset` along with a new typed dict, `SystemPromptCustom`, and both depend on CLI 2.1.257+.